Halfway through an afternoon in a huge monorepo, Dmitri hears his laptop fans spin up. His activity monitor shows Claude Code near the top for processor and memory use. He has kept a single session open since morning, across three unrelated tasks.

Claude Code works with most development environments, but it may consume significant CPU or memory when it processes large codebases. Three remedies apply to Dmitri's situation. First, he can run the following command regularly, which summarizes the conversation to reduce context size:

```
/compact
```

Second, he can close and restart Claude Code between major tasks instead of carrying one session through the whole day. Third, he can consider adding large build directories to the repository's `.gitignore` file. His monorepo has a bulky build output folder that isn't listed there yet, so it is a candidate.